A department's central IT lead, who is a tenant administrator in Claude for Government, had to report total usage across all the department's organizations, including two that had been shut down in the spring. He expected to add the numbers up by hand.

Ask Claude, the question panel in the admin portal, can read this for tenant administrators. For any of his organizations, Claude can read members and their access, seat tiers, seats, usage, limits, credits, and **Readiness** steps. It can read usage totals across the organizations, deactivated ones included. It can also read summaries of the tenant's **Identity and access**, **Seats**, **Billing**, **Readiness**, and **Admins** pages, and those summaries include the names of billing accounts.

Usage and credit reports are withheld from Claude while the **Organization Analytics connector** setting is off and locked at the tenant level.